A Workspace Limited Developer on Claude Platform has the two core permissions of a Workspace Developer: creating and managing API keys, and using the API. The difference shows up in the Claude Console interface. There the role cannot download or delete files on the Files page, and for Claude Managed Agents it cannot open or start sessions, open memory stores, or manage deployments. None of these limits extends to the API, and they are not a security control.